`OfCloud` is the field of `anthropic.BetaEnvironmentNewParamsConfigUnion` that makes a Claude Managed Agents environment a cloud environment. In the Anthropic Go SDK it holds a pointer to `anthropic.BetaCloudConfigParams`, and the union itself is assigned to the environment's `Config`. Network settings go inside, in the `Networking` field.

```go
Config: anthropic.BetaEnvironmentNewParamsConfigUnion{
    OfCloud: &anthropic.BetaCloudConfigParams{
        Networking: anthropic.BetaCloudConfigParamsNetworkingUnion{
            OfLimited: &anthropic.BetaLimitedNetworkParams{
                AllowPackageManagers: anthropic.Bool(true),
            },
        },
    },
},
```